**Pinning, publishing, downloading or deleting a Google Drive revision**

To pin a version of a file, send `{"keepForever": true}` by `PATCH`; to publish one, for Workspace files, send `{"published": true}` the same way. Fetching a version's content works only for binary files and uses `GET` with `?alt=media`. Removal by `DELETE` is for revisions other than the head. All of these operations target one Google Drive API v3 path, as the google-drive-api skill in Anthropic's claude-tag-plugins lays out:

```
/files/{fileId}/revisions/{revisionId}
```